**Code review: a Python agent that relies on tool search**

The script under review uses the Python Claude Agent SDK with tool search, the feature that loads tool definitions only when the agent searches for them. The team's MCP server exposes a Slack tool named `query_slack`. The submitted code was:

```python
options = ClaudeAgentOptions(
    mcp_servers={
        "enterprise-tools": {"type": "http", "url": "https://tools.example.com/mcp"}
    },
    allowed_tools=["mcp__enterprise-tools__*"],
)

async for message in query(prompt="Find yesterday's release thread", options=options):
    if isinstance(message, ResultMessage) and message.subtype == "success":
        print(message.result)
```

**Comment 1: unguarded loop.** This is a single-shot `query()` call. When a run ends in an error result, the SDK yields that result and then raises, and nothing here catches the exception. Put the loop inside `try`/`except`.

**Comment 2: no hint about what can be searched.** Add a `system_prompt` that lists the tool categories. Use the `claude_code` preset with the `append` key, so the preset's prompt is kept and your sentence is added to it.

**Comment 3: the tool name.** On the server, rename `query_slack` to `search_slack_messages`. The more descriptive name surfaces for a wider range of requests.

The revised version, placed inside `async def main()`:

```python
options = ClaudeAgentOptions(
    mcp_servers={
        "enterprise-tools": {"type": "http", "url": "https://tools.example.com/mcp"}
    },
    allowed_tools=["mcp__enterprise-tools__*"],
    system_prompt={
        "type": "preset",
        "preset": "claude_code",
        "append": "You can search for tools to interact with Slack, GitHub, and Jira.",
    },
)

try:
    async for message in query(prompt="Find yesterday's release thread", options=options):
        if isinstance(message, ResultMessage) and message.subtype == "success":
            print(message.result)
except Exception as error:
    print(f"Session ended with an error: {error}")
```

The file imports `query`, `ClaudeAgentOptions` and `ResultMessage` from `claude_agent_sdk`.